**We're adding the Claude apps gateway to our platform. Does it need special treatment, like sticky storage or a dedicated VM?**

Deploy it the way you deploy any other stateless service. The Claude apps gateway is one stateless Linux binary, and it coordinates through Postgres, so your existing pattern for stateless workloads applies.

Placement matters more than the hosting style. Keep the gateway inside your organization's network, at a spot where developers can connect to it over HTTPS and where it can connect outward to your identity provider (IdP), the system that signs developers in. Give it the same care you give any service that holds a production credential.